**Delegation before any helper is written**

Dario is prototyping a repository explorer over a weekend with the Claude Agent SDK. He would like Claude to hand some digging to a second agent, but he has no idea yet what specialists he needs and doesn't want to write prompts for them this early. He assumes delegation is impossible until he does.

It is already available. The Claude Agent SDK includes a built-in subagent named `general-purpose`. A subagent is a separate agent instance that the main agent spawns for a focused subtask, and Claude can invoke this one at any time via the Agent tool, without the developer defining anything. Dario needs no `agents` parameter and no markdown files in `.claude/agents/` for it.

Once he knows which specialists he wants, he can define his own with the `agents` parameter in the `query()` options, the recommended approach for SDK applications.